The `planning-goals` skill in Anthropic's anthropics/commerce-agents repository has Claude send a plan's steps first, without items, only when the steps themselves are in doubt: the customer asks where to start, or the goal cuts along more than one line. On that framing turn, `present_plan`, the tool that shows the plan, carries labels and the budget split but no products, the one turn it goes out without them. Claude's text asks the one question that would most change the outline, and the items come next turn. The question never goes out without the plan.